**Q: I'm new to this and a bit lost. Once a Common Room compose-outreach email has mentioned what the prospect did, what's supposed to come next?**

Two things follow, in order. The formats guide in the Common Room plugin's compose-outreach skill places a "Value Bridge" after the opening. This is 1-2 sentences that connect the prospect's signal, the activity the opening mentioned, to something the sender can help with, and the guide says to be concrete. After that comes the Ask: a single, specific, low-friction next step. The guide's example email notes that teams often hit "[common blocker] around this stage", offers to "walk through how [similar company] handled it if useful", and closes with "15 minutes this week?"